A customer quality liaison at a small job shop wants to write that a cracked weld has never happened before, because the search of past records had nothing to search. The root-cause-capa skill in Anthropic's Claude for Manufacturing plugin forbids that wording. The NCR, or nonconformance report, already carries a recurrence finding from the history search made at its creation. The skill tells Claude to read that finding forward rather than re-derive it, and to weight it heavily. One possible value is:

```
no_searchable_history
```

The skill states that this value is not a first occurrence and must never be written as one. Recurrence is the fourth of the skill's pattern checks, after SPC (statistical process control) drift, clustering of failures, and correlation with a maintenance event.